**Who wrote the last `user` message?**

Sometimes the answer is your application, not a person. With async tools on Claude Platform, a call may finish after Claude's turn is over, and your code can then pass the outcome along in a `user` message holding nothing except late results. No human agreed to anything by way of that message. A refund that Claude requests in the following response still needs its approval confirmed from your own records, filled by the approver or the checking system.